**C# and Go: constant names for a `tool_result` that's still in progress?**

`ToolResultBlockParamStatus.Running` in C# and `anthropic.ToolResultBlockParamStatusRunning` in Go. Both SDKs use a typed constant to mark an async tool call on the Claude Messages API as running, which means your application has started slow work and will send the outcome in a later `tool_result` for the same call.

On a C# `ToolResultBlockParam`:

```csharp
Status = ToolResultBlockParamStatus.Running
```

On a Go `anthropic.ToolResultBlockParam`:

```go
Status: anthropic.ToolResultBlockParamStatusRunning
```

The C# name has a dot before `Running`, while the Go name is one identifier after the package prefix. Declare the wait tool in `tools` too, and don't set `is_error` on a block that has a status.